Midway through building a school timetable with a planner on Claude Opus 5.6, the administrator learns the gym is closed on Fridays. The developer needs this treated as an operator rule without paying to reprocess the cached staff and room lists.

A mid-conversation system message fits: a `role: "system"` entry in `messages` on the Messages API. The `cache_control` breakpoint marks the last block that is identical across requests, which can be the end of the top-level `system` field, the end of the tool definitions, or a stable point in the history. The new message goes after it, so the prefix hash is unchanged and the cache hits.

```json
[
  { "role": "user", "content": [
    { "type": "text", "text": "...staff and rooms...", "cache_control": { "type": "ephemeral" } }
  ] },
  { "role": "assistant", "content": "Draft timetable: ..." },
  { "role": "user", "content": "Add Year 9 sport." },
  { "role": "system", "content": "The gym is closed on Fridays." }
]
```